**Troubleshooting date ranges in the Usage and Cost Analytics API**

These entries cover both endpoints of Claude Platform's beta Usage and Cost Analytics API, `/v1/organizations/analytics/usage` and `/v1/organizations/analytics/cost`. A time bucket is the UTC interval (`1m`, `1h`, or `1d`) that `time_bucket_width` splits results into.

**The response covers different times than requested.** Both ends of the range round down to a UTC bucket boundary. With `time_bucket_width=1h`, asking for `2026-09-01T10:43:00Z` to `2026-09-01T15:43:00Z` yields 10:00 to 15:00 UTC. With no bucket width, both ends round down to the hour.

**The last day is missing.** `ending_at` is exclusive, while `starting_at` is inclusive. To include all of September 30, end at `2026-10-01T00:00:00Z`. Timestamps use RFC 3339 and carry a UTC offset.

**A bucketed request has no end time.** Setting `time_bucket_width` makes `ending_at` mandatory, so supply it explicitly.

**A per-minute query covers several days.** With `time_bucket_width=1m`, the span cannot exceed 24 hours. Split the query by day or choose a wider bucket.

**An open-ended query stops early.** An omitted `ending_at` becomes 31 days after `starting_at` or the current time, whichever comes first. No request can span more than 31 days.

**Older history is out of reach.** `starting_at` has two constraints: it cannot be before January 1, 2026, and it must lie within the last 456 days.

**A project report follows other rules.** Grouping by claude.ai project or project tag brings its own limits on range, time bucket, and `ending_at`.